A wedding photographer edits at a desktop computer on weekdays and spends weekends at venues with only a phone. She has a business Google login and a personal one, and she wonders whether using both with Claude is limited to one kind of device.

It is not. Multiple connected Gmail, Google Calendar, and Google Drive accounts work on claude.ai, the Claude desktop app, and the Claude iOS and Android apps. She can look for an open date across both calendars in the desktop app at her studio, or search both inboxes in the phone app at a venue. The condition to check is her plan, since the feature is in beta on Free, Pro, and Max. To add the second account, she opens Gmail, Google Calendar, or Google Drive in Customize and chooses Add another account.